Noor and her pairing partner both review Claude Code sessions before committing. On his machine, pressing `Ctrl+E` while looking at the detailed history reveals all the content. On hers, it doesn't, and she suspects a broken keyboard setup.

The renderer is the first thing to check. In Claude Code's transcript viewer, opened with `Ctrl+O`, `Ctrl+E` toggles showing all content, but the shortcut is available in the classic renderer only and not in fullscreen rendering. Noor runs `/tui` with no argument to see which renderer is active. If it reports fullscreen rendering, that accounts for the difference between the two machines.

Her partner, who uses the classic renderer, would like the toggle on another key. He can rebind it through the `transcript:toggleShowAll` action.